**Avoiding paid eval rounds that cannot show a win**

The expensive way to learn that a Claude app eval is too coarse is to find out after several paid rounds of iteration. Prevention happens while the input set is being sized: decide what improvement would justify acting, then plan the number of cases and the repetitions per case jointly so the eval can resolve it. The figure to compare with that improvement is the noise floor, the chance variation in the score.